**Is there a Claude plugin from The Economist, and what does it actually do?**

There is one called The Economist - Graphs. It appears among the plugins in the Claude marketplace on claude.com, where it carries the tagline "Polls, charts & insights". The listing says that the plugin retrieves data from The Economist's Trump tracker and visualises it. The tracker's subject is the president's popularity, so the polls and charts in the tagline concern that topic. The listing names a single tool, `economist_trump_approval_tracker`, and offers an "Add to Claude" link for the plugin.